A developer is packaging know-how about a warehouse inventory system for Claude: everyday usage, advanced features, method listings, and worked samples. Her first sketch is a tree in which each page leads to a more detailed one, like a wiki.

For an Agent Skill, a folder whose main instructions live in `SKILL.md`, a flat layout is the better choice. References should stay one level deep, with every reference file linked directly from `SKILL.md`:

```markdown
# SKILL.md

**Basic usage**: [instructions in SKILL.md]
**Advanced features**: See [advanced.md](advanced.md)
**API reference**: See [reference.md](reference.md)
**Examples**: See [examples.md](examples.md)
```

Direct links ensure that Claude reads complete files when it needs them. A file reachable only through another referenced file might be read partially, leaving information out. Before shipping, she can check that each reference file in the folder has its own link in `SKILL.md`.